**Q: Which tools does Common Room's roi-attribution skill call?**

The roi-attribution skill in the Common Room plugin uses four tools:

- `commonroom_get_catalog` returns the catalog in which the skill finds the ids of CRM object types such as Opportunity and Account.
- `commonroom_list_objects` reads CRM records.
- `commonroom_query_analytics` reads rep actions.
- `commonroom_list_action_logs` reads per-contact workflow history.

The last one carries a condition: it is available only where contact actions are enabled. The skill combines these tools to tie Common Room rep activity to Salesforce opportunities, pipeline and closed won deals.